**Glossary: terms for running long, multi-step work on the Claude API**

*Compaction.* A beta feature for lengthy multi-turn conversations on Fable / Mythos 5/5.1/5.2, Opus 4.6+ and Sonnet 4.6+. Once enabled, it has the server condense earlier context into a summary automatically when input tokens reach the compaction trigger. The trigger's default is 150K.

*`stop_reason`.* The response field that reports why the model stopped generating. The remaining entries are values that it can hold.

*`end_turn`.* Claude brought its answer to a natural close.

*`stop_sequence`.* Generation halted at a custom stop sequence.

*`max_tokens`.* The reply ran into the request's `max_tokens` limit and is cut short. A higher limit or streaming is the remedy.

*`tool_use`.* Claude is asking to call a tool. The application runs that tool and continues the exchange.

*`pause_turn`.* In an agentic flow, the model has paused, and the work can be resumed.

*`schema_enforcement_failed`.* The output never conformed to the schema that the developer supplied. The application discards it and runs no tools.

*`refusal`.* Claude declined for safety reasons. The response then includes `stop_details`, an object holding structured information about the decline. With the Anthropic Python SDK, a guard comes before the field reads:

```python
if response.stop_reason == "refusal" and response.stop_details:
    category = response.stop_details.category
    explanation = response.stop_details.explanation
```

Grouped by what happens next, `tool_use` and `pause_turn` leave the job open, `max_tokens` leaves the reply incomplete, and `schema_enforcement_failed` leaves nothing that the application may use.